**Root ownership for a test status line on macOS and Linux**

Root ownership with no write access for group or others, on the file and on every parent folder, is what Claude Desktop on third-party (3P) requires before it runs the program behind the text above the message box. On a macOS or Linux test device, these terminal commands create `/opt/example/bin`, copy in a sample saved as `status-line`, and set the owner and permissions:

```bash
sudo mkdir -p /opt/example/bin
sudo cp status-line /opt/example/bin/status-line
sudo chown -R 0:0 /opt/example
sudo chmod 755 /opt/example /opt/example/bin /opt/example/bin/status-line
```

The status line program then lives at `/opt/example/bin/status-line`.